Dmitri manages operations for a youth literacy charity. He has set aside a week to gather paperwork, expecting a long review before his staff can get Claude at a charity rate.

For the Team plan, he can drop that schedule. Claude for nonprofits confirms an organization's nonprofit status through Goodstack, a partner of Anthropic, and the step consists of completing a short form. Verification for a Team plan takes 2–3 minutes. Should the verification run into trouble, Goodstack is the party Dmitri contacts about it.

The route is different if his charity wants the Enterprise plan, the other plan available at nonprofit pricing. Enterprise pricing is arranged by contacting Anthropic's sales team, and the 2–3 minute figure applies only to Team plans.